Listings on a second-hand furniture marketplace get their pictures from two places. Some are files that staff saved on disk, and others already sit at a web address. The developer, who works in Python, wonders whether Claude needs all of them in one form.

It does not. In the Claude Messages API, an image block is a piece of a user message whose `source` object supplies the picture, and `source` comes in two types. With `"type": "base64"` the image bytes travel inline as an encoded string, which suits a local file. With `"type": "url"` the block carries an address, which suits an image hosted online. The marketplace can pick per picture:

```python
# local file; image_data is the base64-encoded string
local_source = {"type": "base64", "media_type": "image/png", "data": image_data}

# hosted image
hosted_source = {"type": "url", "url": "https://example.com/image.png"}

image_block = {"type": "image", "source": hosted_source}
```